Two identical reorder emails reached a flour supplier the morning after a restaurant group recovered its purchasing system from a backup. The group's agent runs on self-hosted Claude Managed Agents and sends those emails through a tool call. The developer suspects a bug in the tool.

The database restore is a likely explanation. After a restore of a self-hosted Claude Managed Agents database, unfinished agent turns run again, and the tool calls in those turns can repeat. If the purchasing agent's turn counted as unfinished, it ran a second time and could have called the email tool again, even though the first email had already gone out.

Before the next restore, the developer can list the tools that act on outside systems, such as email and ordering, and plan to check those systems for duplicates once the deployment is running again.